**I'm new to the Claude API and assumed that deleting an invite gives back an empty response. Is there anything to parse?**

There is. A successful call to Delete Invite, `DELETE /v1/organizations/invites/{invite_id}`, returns an object with three fields. The `type` field gives the deleted object type, and for invites it is always `"invite_deleted"`. The other two, `invite_id` and `id`, are strings that identify the invite you just deleted. They always hold the same value, but `id` is deprecated, so read `invite_id` in your code. Checking that `type` equals `"invite_deleted"` tells you that you received the deletion result for the pending invite.